Only the grading worker of an online cooking school should reach Claude, even though the school runs many other pods on Azure Kubernetes Service (AKS). The worker uses Entra Workload Identity and has its own managed identity.

A federation rule in Workload Identity Federation expresses this. It tells the Claude API which Microsoft Entra token claims to match and which service account the token maps to. For AKS, match `oid` (the managed identity's object ID) and `tid` (the tenant ID):

```json
{
  "name": "azure-inference-worker",
  "issuer_id": "fdis_...",
  "match": {
    "audience": "<APP_ID>",
    "claims": {
      "oid": "<object ID>",
      "tid": "<TENANT_ID>"
    }
  },
  "target": {
    "type": "service_account",
    "service_account_id": "svac_..."
  },
  "workspace_id": "wrkspc_...",
  "oauth_scope": "workspace:developer",
  "token_lifetime_seconds": 600
}
```

With v2.0 tokens, `<APP_ID>` is the client ID of the app registration representing the Claude API audience. `issuer_id` points to the tenant's federation issuer.